Rule-based pattern matching, which Anthropic says traditional security tools often use, catches known vulnerability patterns. Its weaknesses, in Anthropic's account, are that false positive rates can be high and complex issues can be missed. The company's alternative reads Git history, traces data flows, and understands business logic, with the aim of finding real vulnerabilities and generating real fixes. That alternative is Claude Security, which scans code with Claude Mythos 5.1.